`Anthropic\RequestOptions` is the class through which the Anthropic PHP SDK sends undocumented or extra parameters to any endpoint. Its static `with()` constructor accepts `extraQueryParams` for the query string, `extraBodyParams` for the request body and `extraHeaders` for headers. Spell each key as the API does, for example `max_tokens`.

```php
use Anthropic\RequestOptions;

$message = $client->messages->create(
    maxTokens: 1024,
    messages: [['role' => 'user', 'content' => 'Hello, Claude']],
    model: 'claude-opus-5-6',
    requestOptions: RequestOptions::with(
        extraQueryParams: ['my_query_parameter' => 'value'],
        extraBodyParams: ['my_body_parameter' => 'value'],
        extraHeaders: ['my-header' => 'value'],
    ),
);
```